`file_upload` is the member of the Anthropic TypeScript SDK's beta browser toolset (`browser_toolset_20260801`) whose calls pass through the developer's `filePolicy` first. For this member, the `paths` and `document_ids` that later steps see are the ones the file policy returned. Both the developer's `confirm`, which runs on every call, and the driver's `file_upload` method get those values in place of the ones the model sent.